A freelancer is improving a Claude-powered grant-proposal reviewer for a client who set a spending limit on eval runs. She estimates the total from successful cases only, and she plans to quit the moment the limit arrives.

When cost is a guardrail in eval hill-climbing (repeated rounds of changing an app and re-scoring it), both habits need correcting. Cumulative spend is recomputed every round from the `results.jsonl` files plus the billed usage on failed attempts recorded in `errors.jsonl`. That total is checked against the agreed ceiling each round.

If the next round would go over, she asks the client before running it. The ceiling is also not a wall to stop at silently. When the score on the held-out test set is clearly still climbing, she offers to continue past the limit and lets the client decide.